**Before I start scripting workload identity federation: which credential should I export?**

*I plan to create a service account first, in Python. Everything else we automate on Claude Platform uses an `sk-ant-admin` key.*

That key won't work for this part of the Admin API. Service accounts, federation issuers and federation rules reject API keys and require an `org:admin` OAuth token. Put the token in `ANTHROPIC_AUTH_TOKEN`, which the default client reads automatically. Watch the precedence: if `ANTHROPIC_API_KEY` is also set, the SDK uses the API key, so unset it for this script. Then create the account:

```python
sa = client.beta.organization.service_accounts.create(name="inference-worker", organization_role="developer")
```

Keep `sa.id`, because a workload identity federation (WIF) rule names it as its target. SDK releases from August 26, 2026 on have this method.